`workspace:write:admin` is the Zoom classic OAuth scope described as "Edit workspace reservation information for the account". In the classic scopes reference of the partner-built Zoom plugin (`anthropics/knowledge-work-plugins`), it includes what `workspace:write` covers, namely creating, updating and deleting reservations and updating workspace settings. It adds creating, updating and deleting workspaces; creating, editing and deleting workspace assets; adding, updating or deleting floor maps; setting and deleting desk assignments; setting a Workspace Calendar Free/Busy Event; and checking in or out of a reservation. A scope here is a permission granted to an app.